**A short glossary of refusal recovery terms on Claude Platform**

Five terms recur whenever developers plan what an application does after a model on the Claude API refuses a request.

**Fallback.** This is the move from a model that refused a request to another model. Claude Platform supports two places for it: the developer's own code, or the server.

**Client-side retry.** This is fallback written by the developer. The application spots the refusal itself and resends the request to a second model.

**Server-side fallback.** In this form of fallback, another model takes over the response on the server, so the application does not have to resend the request. It is compatible with streaming. An interface can keep putting text on the screen as it arrives, including when the takeover happens partway through the response.

**Fallback credit retry.** This is a retry that carries a credit token. Acceptance is not guaranteed, because the Claude API may reject the token, and an application that uses these retries needs a plan for that outcome. The example "Recovering from a rejected fallback credit retry" moves down through simpler retries and avoids running server tools (tools that run on the server) a second time.

**Second batch.** This is the recovery step for batch workloads. Once the first batch has results, the application looks through them for the requests that were refused. It then submits those requests to a different model in a new batch. The example "Retrying refused batch requests" shows both steps.